When Claude asks for permission to run a script, Ingrid, a bioinformatics researcher with a screen reader, taps the arrow keys and cannot tell which choice is highlighted.

Screen reader mode in Claude Code turns arrow-key menus, including permission prompts, into numbered lists. Claude Code announces each option as a numbered line, followed by a `Select with numbers` prompt that names the valid range. Ingrid types the number of the option she wants and presses Enter. The `/effort` selector, a slider outside this mode, becomes the same kind of numbered list.

Mistakes are recoverable. If she types a number that isn't on the list, Claude Code announces the valid range and lets her try again. If the menu's prompt ends with `or Escape to cancel`, pressing Escape cancels it.

She enables the mode for a session with `claude --ax-screen-reader`.